Claude's research feature can synthesize information across multiple sources with proper citations, and it produces a longer final report. The sources can come from the web and from the user's integrations, which are services connected to Claude. Research can also be combined with extended thinking, Claude's capability for complex reasoning, so that Claude plans its approach thoughtfully.